**Why a hand-loaded copy of Claude Code's security mod only passes events**

Carrying an event past the hooks of a person's installed plugins requires a seat in a managed tier of Claude Code. The hook call that does it, shown first, is refused anywhere else, which leaves only the pass shown second:

```ts
next.to(e, "append")
next(e)
```

Someone who points `--plugin-dir` at the security mod's folder therefore gets a plugin able to do nothing but pass events along. The folder is an ordinary plugin folder, yet `next.to` is the one move that matters for `sec-default`.